A value like `"us-central1"` has to be given to the Anthropic Python SDK's `AnthropicGoogleCloud` client when that client derives its own base URL for Claude on Google Cloud, and it is not required otherwise. The project and workspace ID each have an environment variable, but this setting has none. The way to supply it is the `location` argument.